Choosing a model for an agent that writes multi-agent programs starts with five families. Opus options are `claude-opus-5-6`, `claude-opus-5-5`, `claude-opus-5`, `claude-opus-4-8`, `claude-opus-4-7`, `claude-opus-4-6`, and `claude-opus-4-5-20251101`. Sonnet options are `claude-sonnet-5-6`, `claude-sonnet-5-5`, `claude-sonnet-5`, and `claude-sonnet-4-6`. Haiku has `claude-haiku-5-5` and `claude-haiku-4-5-20251001`. Fable has `claude-fable-5-2`, `claude-fable-5-1`, and `claude-fable-5`. Mythos has `claude-mythos-5-2`, `claude-mythos-5-1`, `claude-mythos-5`, and `claude-mythos-preview`. Together these are the supported models for workflow runs, a beta part of Claude Managed Agents.